**Q: A teammate says PR Steward can't merge anything, so we don't need branch protection for it. Is he right?**

He's overstating it. PR Steward, the agent that works on your open GitHub pull requests, is designed not to approve or merge them. Design and enforcement differ here, though. In an Anthropic-hosted environment, Anthropic's service refuses a request to approve a pull request, but it doesn't refuse a merge. Merging is left to GitHub's branch rules. Permission rules and auto mode's check do run on merge commands first, but a command that's written another way can pass both. Set up branch protection that requires the approvals you want before anything merges, so that GitHub itself enforces the requirement.